For a grant progress report, Dr. Whitlock wanted a picture of his volcano plot, while his bioinformatician asked for the numbers behind it. He noticed two download buttons and wasn't sure which gave what.

In Claude Science, a cell map or gene expression view opened on a computer has two download icons. The one inside the viewer saves the view as a PNG image, which suits the report. The one at the top of the panel saves the data file, which is what the bioinformatician wants. The files behind these views contain Dr. Whitlock's sample names and gene levels. He should look them over before he shares the chat or shares a single result with anyone.